**Q: Our identity provider mints JWTs valid for 12 hours. Will they work with workload identity federation on the Claude API, or is there a cap?**

The default cap is too short for them, but you can raise it. A federation issuer's `max_jwt_lifetime_seconds` sets the maximum allowed spread between `iat` (issued-at) and `exp` (expiry) for assertions from that issuer. It defaults to 3600 seconds (1 hour) and accepts 1 to 176400 seconds, which is up to 49 hours. For 12-hour tokens, send this body to the beta endpoint `POST /v1/organizations/federation_issuers`:

```json
{
  "issuer_url": "https://idp.example.com",
  "name": "internal-idp",
  "max_jwt_lifetime_seconds": 43200
}
```

Assertions must carry both `iat` and `exp`, and one with a missing `iat` is rejected.